**`run_conversation(messages)`: a Python loop for Claude tool use on Vertex AI**

`run_conversation(messages)` drives a multi-turn tool conversation with Claude on Google Cloud's Vertex AI. Inside `while True:` it gets a response from `chat`, stores it with `add_assistant_message`, and breaks if no tool is requested. Otherwise `run_tools` executes the requested tools, `add_user_message` stores their result blocks, and the loop starts again. It returns `messages` at the end. The four functions it calls are the application's own helpers, and the `if` condition is pseudocode.

```python
def run_conversation(messages):
    while True:
        response = chat(messages)

        add_assistant_message(messages, response)

        # Pseudo code
        if response isn't asking for a tool:
            break

        tool_result_blocks = run_tools(response)
        add_user_message(messages, tool_result_blocks)

    return messages
```